Code that passes a grading rubric as an argument while creating a Claude Managed Agents (beta) session has put it in the wrong place. A creation call in the Python SDK looks like this, with no goal attached:

```python
session = client.beta.sessions.create(
    agent=AGENT_ID,
    environment_id=ENVIRONMENT_ID,
    title="Financial analysis on Costco",
)
```

The names `outcome`, `rubric` and `description` do not belong in that argument list. The goal and its grading criteria travel in an event, sent after creation or seeded once through `initial_events`, and the type of that event is `user.define_outcome`.